**Voyage embeddings pricing? Checked the Claude Cookbooks guide, found no numbers.**

The Voyage AI embeddings guide in the Claude Cookbooks (`third_party/VoyageAI/how_to_create_embeddings.md`) doesn't list any prices. Its Pricing entry says that pricing information is available on the pricing page of the Voyage website, at docs.voyageai.com/pricing, and should be checked there. For background, the guide explains that Anthropic does not offer its own embedding model and has partnered with Voyage AI as its preferred provider for text embeddings. To budget for models such as `voyage-2` or `voyage-code-2`, take the figures from Voyage's pricing page.